Which is easier to accept: a process that polls while there is nothing to do, or an endpoint reachable by Anthropic? The answer decides how a self-hosted Claude Managed Agents (beta) worker should claim work. Tolerating the idle process buys a worker whose traffic is limited to outbound HTTPS, with no exposed endpoint, and this is the always-on pattern. Hosting the reachable endpoint lets you drop the idle poller, and this is the webhook-triggered pattern, supported by the SDK workers but not by the `ant` CLI.